On Friday afternoon, a developer at a gym chain pasted one sample member message into his new Claude prompt, liked the reply and shipped it. By Monday, members had sent rambling complaints, half-finished sentences and questions about unrelated topics, and the feature was producing replies that staff could not use.

He had taken the riskiest path after drafting a prompt: testing it once and deciding that it was good enough. A Claude prompt checked this way carries a significant risk of breaking in production when users provide unexpected inputs. One good result shows only that one input worked.

The fix is prompt evaluation, which is automated testing with objective metrics. He runs the prompt through an evaluation pipeline that scores it on a variety of member messages, then revises it based on those scores.